**Scope of the Messages API breaking changes in Claude API version `2026-10-21`**

The Messages API breaking changes that arrive with Claude API version `2026-10-21` cover three kinds of request: calls to the Messages API itself (`POST /v1/messages`), token counting, and each individual request inside a Message Batch created with `2026-10-21`. The changes reject `document` blocks placed directly in `assistant` messages, non-empty `citations` arrays on `text` blocks in `user` messages, and the sampling parameters `temperature`, `top_p` and `top_k`. An integration moving from `2023-06-01` needs to check its code on all three paths.